**Q: My notes say the Cora plugin exposes six tools to Claude. Is that count right, and what are they called?**

Six is correct. The Claude Marketplace listing for Cora, a plugin that brings a company's customer operation into Claude, shows these tool names:

- `activate_skill`
- `call_tool`
- `list_custom_skills`
- `load_custom_skill`
- `search_tools`
- `whoami`

Three of the names refer to skills (`activate_skill`, `list_custom_skills` and `load_custom_skill`), and two refer to tools (`call_tool` and `search_tools`). The remaining one is `whoami`.